**How a Ramp employee hands work to Inspect**

Inspect is Ramp's internal background agent. These steps follow the description that Ramp CTO Rahul Sengottuvelu and Staff Software Engineer Austin Ray gave in Anthropic's Office Hours with Boris Cherny interview.

1. **Pick a task.** Sengottuvelu said Inspect can be asked to solve a support ticket, fix a GitHub issue, or look at a Sentry error, a Linear ticket or a Zendesk ticket.

2. **Start a session.** Inspect is accessed via the web, and many people kick it off from Slack. In the middle of a conversation, someone mentions @Inspect and asks it to handle something, investigate, or put up a pull request (PR) with a fix. Ray said this ended up being the main way adoption spread: a person would hop into someone else's thread and tag @Inspect, and the colleague would react with "oh, you can just do that?"

3. **Let it work with a builder's tools.** Inspect runs in the background on Modal. Ramp has tried to give it everything a Ramp product engineer or design person would have, among them GitHub, Linear, Slack, Datadog and Sentry, which is why Sengottuvelu called it "basically a digital coworker."

4. **Take over or collaborate.** Every PR comes with its own virtual machine (VM), which keeps running for a little while so that people can take over the session and work together. Sengottuvelu described this as link based and multiplayer.

People sometimes feel the urge to move back to local development. Ramp's response has been to give Inspect the additional tool, repo or dependency that lets them stay further in the background. Sengottuvelu said Ramp hasn't fully finished that project.